Wen is building a server that lets an AI agent test web pages. One call opens a browser and later calls click buttons in it. She keeps the open browser in a variable tied to the connection and assumes the next call will find it there.

That design depends on something the Model Context Protocol (MCP) does not offer. In specification version 2026-07-28, MCP has no protocol-level session, so a server cannot rely on implicit per-connection state to relate one tool call to the next.

The specification's non-normative guidance covers servers that need state across calls, such as a shopping cart, an open browser context or a database transaction. Such a server should return an explicit handle, meaning an identifier for the stored state, from a creation tool. It then accepts that handle as an argument on subsequent calls. Wen's browser-opening tool returns an identifier, and her click tool takes it as an argument.